**One Framework, Three Roads**

"One Framework, Three Roads" is Jamf's AI governance model, developed by Nick Benyo, Principal Solutions Architect on Jamf's Enterprise AI and Automation team. It applies one consistent set of principles around data security, acceptable use and documentation, but provides three distinct paths based on use case complexity. The model is designed to be self-sorting, and Anthropic's case study on Jamf's Claude Enterprise rollout says nobody has to ask which process applies.